**Throwaway certificate authority or your own?**

Ingrid administers developer workstations and is turning on HTTPS inspection in Claude Code's sandbox proxy. For a first test she doesn't want to create any certificates. For the rollout she would like to use a certificate authority that her team already keeps on disk.

Claude Code's experimental `sandbox.network.tlsTerminate` setting covers both cases. It is an object with two optional strings, `caCertPath` and `caKeyPath`, each a file path. An empty object generates an ephemeral certificate authority for the session:

```json
{"sandbox": {"network": {"tlsTerminate": {}}}}
```

Setting both paths uses your own certificate authority:

```json
{
  "sandbox": {
    "network": {
      "tlsTerminate": {
        "caCertPath": "/etc/example/ca.crt",
        "caKeyPath": "/etc/example/ca.key"
      }
    }
  }
}
```

Ingrid puts the key in user or managed settings, because a repository can't switch it on or supply a certificate authority.